`tool_reference` is the block type in which the Claude API reports the matches from a tool search. After a Claude 4.5 or later model queries the catalog with the tool search tool, the API runs the search and returns the matching tools in this form. The default is up to 5 results. Claude can set a `limit` in its search input to use something other than the default.